**I'm revoking a leaked connect token on our Claude Enterprise MCP tunnel. What if Revoke errors out? And if it works, should I hold off until existing connections drop?**

Count the failures. If the revoke fails twice, switch to the response for a compromised MCP tunnel.

If the revoke succeeds, don't hold off. Continue the leak response without waiting for the connect token's open connections to end. The next step is checking the tunnel's certificates and tokens: the engineer who runs the tunnel stack lists the certificate authorities that should be there, and an Owner compares that list with the tunnel's page. For a leaked connect token, deploying new connect tokens follows that check.